**Case study: why a strict state machine misreads workflow runs**

A team building a job monitor on Claude Managed Agents (beta) turned on dynamic workflows for its agent, which makes `workflow_run.*` events arrive on the session's stream. Its first model of a run was a straight line: created, running, ended. Four revisions followed.

The first concerned creation. `workflow_run.created` supplies `workflow_run_id`, the run's `name` and `description`, and its declared `phases`. The team had started a short timer there and flagged late runs as stuck. The start can come a while after creation, and after an interrupt the status event that normally follows might not appear, so the timer was removed.

The second added a paused state. Besides `workflow_run.status_running` and `workflow_run.status_ended`, there is `workflow_run.status_idle`, sent when a run is paused, for example at the session's budget. A run idle from the start might report idle before it reports running.

The third allowed repetition and gaps. Running is sent again when a run resumes from a pause at the budget. Interrupts are less predictable: the pause might produce no idle event and the resume no running event. The monitor stopped requiring idle and running to alternate.

The fourth separated phases from status. `workflow_run.phase_started` marks entry to a phase and `workflow_run.phase_ended` marks exit. Both include `workflow_run_id` and `workflow_run_phase_id`, and the ended event also includes `phase_started_id`. The monitor now tracks them in their own record.

For the end of a run, the monitor relies on `workflow_run.status_ended`, whose `result` has a `type` (`Result` and `Type` in C# and Go) saying how the run ended.